A translation-management tool lets Claude Fable 5.1 read locale files. In one response the model requests three of them, and one has not been created yet. The developer wonders whether to skip the missing file or send the results separately.

Neither is the pattern. The client walks `response.content`, creates one `tool_result` block per `tool_use` block, links each through `tool_use_id`, and returns all of them in a single user message. A call that failed still gets its block, with an error message as `content` and `"is_error": True`. In Python, with `FILES` mapping paths to text:

```python
tool_results = []
for block in response.content:
    if block.type == "tool_use":
        path = block.input.get("path")
        if path in FILES:
            tool_results.append({"type": "tool_result",
                                 "tool_use_id": block.id,
                                 "content": FILES[path]})
        else:
            tool_results.append({"type": "tool_result",
                                 "tool_use_id": block.id,
                                 "content": f"File not found: {path}",
                                 "is_error": True})
messages.append({"role": "user", "content": tool_results})
```